**Reviewer comments on a draft memo recommending Claude Sonnet 5 for coding agents**

The memo argues for Claude Sonnet 5 on the Claude API using SWE-bench Pro comparisons from Anthropic's "Optimizing for cost and intelligence" page. I support circulating it after four changes.

**1. State the rates.** The cost paragraph gives dollar amounts with no basis. Anthropic's Claude Sonnet 5 figures use $2 USD per million input tokens and $10 USD per million output tokens. Please add both.

**2. Say whose measurements these are.** The draft calls them "published benchmark results." Unless a reference says otherwise, they are Anthropic's internal runs of the benchmarks, and their costs are USD at the list prices that applied on the run date unless noted. For SWE-bench Pro, the run used a 482-problem subset whose scores are not comparable to the public leaderboard.

**3. Add the exposure caveat.** SWE-bench Pro comes from Scale AI's 2025 paper "SWE-Bench Pro: Can AI Agents Solve Long-Horizon Software Engineering Tasks?" and it is public. Models might have seen public tasks during training. The memo assumes this would help all candidates equally, but exposure can raise scores and alter costs by different amounts for different models and settings.

**4. Describe the recall check.** Recall here means a model reproducing parts of a task from training. Anthropic describes a check for it on SWE-bench Pro: a model judge found strong signs of recall on some problems, and Anthropic recounted cost and score comparisons on the subset without them. Readers should learn that the check exists and which benchmark it covers.

The recommendation should also be conditional on a trial with tickets from our own repositories, since Anthropic presents its comparisons as a guide to confirm on your own tasks.